**Why the TypeScript MCP tutorial client misses tool list changes**

If a Model Context Protocol (MCP) server changes its set of tools after a client has connected, the TypeScript chatbot client from the "Build an MCP client" tutorial keeps working from the list it fetched at the start. That client, built on TypeScript MCP SDK 2.0.0 or higher, asks for the tools a single time, right after connecting, and keeps them in `this.tools`. The single request comes from this line in its `connectToServer` method, where `this.mcp` is the SDK `Client`:

```typescript
const toolsResult = await this.mcp.listTools();
```